A primary efficacy endpoint with two outcomes, such as treatment success or failure, can be compared with a chi-square test, or with Fisher's exact test when counts fall under 5. Anthropic's clinical-trial-protocol skill (anthropics/healthcare) lists those tests as the alternative. Its main procedure yields an odds ratio with 95% CI and a p-value from a Wald or likelihood ratio test, reported alongside risk difference and relative risk. That procedure fits `logit(P[success]) = Intercept + Treatment + [Covariates]`, a logistic regression.